**Pull request: add a Haiku reader to the supplier-research agent**

*Stack: Claude Managed Agents (beta), Python SDK.*

*Summary.* Our `claude-opus-5-6` lead has been doing all its own reading. This change introduces a second agent on `claude-haiku-5-5` and lets the lead delegate to it.

*New agent.* The worker is an ordinary agent with `name`, `description`, `model`, `system` and `tools`, and no `multiagent` block. It is created before the lead because the lead's roster needs its ID.

```python
worker = client.beta.agents.create(
    name="Web researcher",
    description="Fast, low-cost, read-only researcher. Give it one well-scoped question; it searches, reads, and reports findings with sources.",
    model="claude-haiku-5-5",
    system="Answer exactly the question you are given. Search and read as much as you need, then report concise findings with a source URL or file path for every claim.",
    tools=[{
        "type": "agent_toolset_20260401",
        "default_config": {"enabled": False, "permission_policy": {"type": "auto"}},
        "configs": [{"name": n, "enabled": True} for n in ("read", "glob", "grep", "web_fetch", "web_search")],
    }],
)
```

The prompt holds the worker to the one question it receives and asks for short findings, each backed by a URL or file path. It cannot change files in the shared container: the toolset is off by default, and the five tools switched on only read, search or fetch.

*Changed agent.* The lead alone has delegation settings. Its `client.beta.agents.create` call now passes:

```python
multiagent={"type": "multiagent_20261001",
            "subagents": {"type": "enabled", "predefined_agents": [worker.id, {"type": "self"}],
                          "inline_agents": {"type": "disabled"}},
            "workflows": {"type": "enabled", "predefined_agents": [worker.id],
                          "inline_agents": {"type": "disabled"}}},
```

Both blocks are enabled. `subagents` lists the worker and a copy of the lead, while `workflows` lists the worker alone.

*Notes for reviewers.* A roster entry is only a reference, so the worker runs on its own model, prompt and tools, and its tokens are billed at its own model's rates. The SDK adds the `managed-agents-2026-04-01` beta header to these calls automatically.